**When Zoom fires `recording.completed`, I get one download link for the whole meeting, don't I?**

Not in the Zoom plugin's webhook server example, which works with a list of files. Its handler for `recording.completed` reads the `recording_files` array from `payload.object`, and each file in that array has its own `file_type`, `download_url` and `id`. The handler loops over the files and logs the type and URL of each, with the download call left commented out. For downloading the recordings, the example (in Anthropic's knowledge-work-plugins repository) refers to recording-pipeline.md.

```javascript
const { id, uuid, topic, recording_files } = payload.object;

recording_files.forEach(file => {
  console.log(`- ${file.file_type}: ${file.download_url}`);
  // downloadRecording(file.download_url, file.id);
});
```